**What is Claude for Teachers, in a nutshell?**

Claude for Teachers is an Anthropic product meant to help teachers be more effective in the classroom. It does two kinds of work. The first is planning: you give it class data you already keep, such as your roster, scores, attendance and notes, and it plans differentiated lessons, meaning lessons with work suited to each group of your students. The second is coaching: it looks at each day's lesson and coaches you on your teaching, on a schedule you set yourself. Verified US K-12 educators can use it free.